The Final Quality Checklist of the pitch-deck skill in Anthropic's anthropics/financial-services repository addresses placeholder instruction boxes, the colored boxes of guidance text in an investment banking PowerPoint template. Before delivery, those boxes must be reformatted or removed. The final deck may contain no colored instruction boxes and no placeholder boxes that were retained with data dumped inside them.